A systems administrator who lives in shell scripts wants to stop Claude from running certain commands and tell it why. Assembling JSON in a five-line script feels like too much ceremony to him.

Claude Code offers a shorter route. A `PreToolUse` command hook runs before a tool call and receives the call's details as JSON on stdin. If it blocks by exiting with code 2, Claude Code routes that the same way as `permissionDecision: "deny"`: the tool call is prevented, and Claude sees the stderr message as the denial reason. The blocking branch of his script can be this small:

```bash
echo "Restarting services is not allowed here; ask the operator." >&2
exit 2
```

The message has to go to stderr, and Claude is its reader, so it should say what was refused. Asking the user or modifying the input uses the JSON `hookSpecificOutput` object.